**The "strengths", "weaknesses", "reasoning" and "score" fields**

"strengths", "weaknesses", "reasoning" and "score" are the four fields of the structured JSON object requested by the example model grading prompt in Claude Academy's course on Claude with Google Cloud's Vertex AI. The prompt goes to a model grader, an AI model that evaluates an AI-generated solution. The first two fields are arrays of 1-3 items, the third is a concise explanation and the fourth is a number:

```
Provide your evaluation as a structured JSON object with:
- "strengths": An array of 1-3 key strengths
- "weaknesses": An array of 1-3 key areas for improvement
- "reasoning": A concise explanation of your assessment
- "score": A number between 1-10
```